**`AnthropicError` when touching `userProfiles` on `AnthropicVertex`**

After upgrading the TypeScript Vertex SDK, my code throws as soon as it accesses `userProfiles` on the client, before any method call. Is this a bug?

**Answer:** No, it is deliberate. Version 0.22.0 of the Anthropic TypeScript Vertex SDK, released on 2026-10-20, made the `AnthropicVertex` client throw an `AnthropicError` when `userProfiles` or `beta.userProfiles` is read. The reason is that `AnthropicVertex`, the client for Claude on Google Vertex, doesn't serve the user profile endpoints. Reading the property is enough to trigger the error, and switching to the `beta` variant won't help because it throws as well. Remove both accesses from any code path that uses an `AnthropicVertex` client.